Rosalind runs customer support for a furniture retailer. Every Monday she pastes the same six paragraphs into Slack to explain to Claude how her team works through the ticketing tool and in what order returns get handled. She is tired of repeating herself and wonders whether the knowledge can be packaged once.

A plugin in Claude Tag, the second generation of the Claude app in Slack, is made for this. A plugin is a package of skills that teaches Claude either how to use a specific tool or how to follow a specific process. Anthropic provides plugins for common tools, so that is the first place to look for the ticketing software. The returns procedure belongs to her company alone, and organizations can add plugins of their own, so the procedure can become a custom plugin.